**`stop_reason: budget_reached` on multiagent threads**

`budget_reached` is the `stop_reason` that a thread reports when it pauses because a Claude Managed Agents (beta) multiagent session has hit its shared budget cap. A thread is one agent's isolated event stream within the session. Threads pause independently of each other, so one may already be paused while another is still completing the request it had in flight. At the session level there is a precedence rule: a thread that is waiting on `requires_action` outranks the cap.